**Q: Agent created, environment created, session started. What's the smallest Ruby skeleton for actually running a turn on Claude Managed Agents?**

A: Three calls under the SDK's `client.beta` namespace, in a fixed order: open the event stream, post the user's message, then iterate over what arrives.

```ruby
stream = client.beta.sessions.events.stream_events(session.id)

client.beta.sessions.events.send_(
  session.id,
  events: [{
    type: "user.message",
    content: [{type: "text", text: "Summarize the repo README"}]
  }]
)

stream.each do |event|
  # handle each event by event.type
end
```

The order matters because the stream delivers only events that occur after it opens. Sending first leaves a gap, and anything the session emits in that gap never appears on your stream. The trailing underscore in `send_` is deliberate too: the Ruby SDK uses it to avoid shadowing `Kernel#send`.